To see how context piles up when nothing manages it, the Claude Cookbook's context engineering notebook of March 20, 2026 lets its research agent work once without compaction, tool-result clearing or memory. The result is examined against a 1M-token window and, hypothetically, against a 200K window, with the same run serving both views. The notebook calls this the baseline. Its Python agent loop, which uses the Anthropic SDK, adds the parameter to the request only when a value is supplied, so the baseline request omits it:

```python
if context_management:
    kwargs["context_management"] = context_management
```